**Does passing `confirm` and a URL policy also get me request filtering and sandboxing?**

No. Running the beta browser toolset of the Python and TypeScript SDKs safely takes six steps, and the SDK applies just three, using the policies and the callable you pass:

- the URL policy for `navigate`
- confinement of uploads and downloads, or leaving uploads off
- gating consequential members with `confirm`

The remaining three fall to your driver (the class that operates the browser) and your deployment:

- intercepting requests in the driver and judging each by the same URL rules
- an egress policy on the container, blocking what the driver can't see
- a dedicated container or VM for the browser host, one per session